An extension to the Model Context Protocol (MCP) for delivering skills directly from MCP servers was under active work by the MCP community as of April 22, 2026. Skills teach an agent how to use a server's tools, and the extension aimed to make the pairing of skill and server portable across every client. A client would inherit the relevant expertise automatically, versioned with the API it depends on. Anthropic expected the pattern to see broad adoption as the extension stabilizes.